**Design note: what a hillclimb/v2 `Variant` tells a reviewer**

A `Variant` in the hillclimb `state.json` represents one version of the system being evaluated, and the renderer displays it in `report.html`. Its fields answer four questions a reviewer brings to a round.

*What changed?* Beyond the mandatory `id` (such as `"baseline"` or `"v1"`), a variant may carry a `label`, a `description` and a `target` naming the surface edited: `"system_prompt"`, `"skill"`, `"tools"` or `"code"`. A markdown `change_rationale` is placed above the diffs. The `diffs` object offers two views, each a list of `{ rel_path, unified_diff }`. The `incremental` list comes from `change.patch` and shows the step from the previous version. The `cumulative` list is recomputed from snapshots and shows everything since baseline.

*Against what, and who won?* Position defines the baseline: it is the first element of `variants`. The winner is whatever `summary.best_variant` names, or the final variant when that field is missing.

*Is anything flagged?* The `model` field holds the distinct `row.model` values as a string or array, and two or more of them yield a "mixed" chip. Adding `suspicious` with a `note` string gives the variant a WARNING badge and tooltip.

*Where do the scores come from?* They come from the rows. The variant-level `metrics` map accepts summary-only figures, and an entry for a metric already present in `examples[].results` has no effect.